**Gateway exits at boot with a Postgres timeout on Cloud Run**

*First time with Cloud Run. My Claude apps gateway container starts, then exits with a Postgres connection-timeout error. Where should I look?*

Check the network path to the database. Either the Cloud Run service isn't attached to the VPC, or the Cloud SQL instance has no private IP on that VPC.

For the service, deploy with `--network` and `--subnet` to get Direct VPC egress, which lets it reach the Cloud SQL private IP directly. The Google Cloud example passes these flags to `gcloud run deploy`, where `$VPC` is the database's VPC:

```bash
--network="$VPC" --subnet=cc-gateway-subnet --vpc-egress=private-ranges-only
```

For the database, create the Cloud SQL instance with `--no-assign-ip` and with `--network` pointing at that same VPC.